If you use the Claude Code VS Code extension with an API key or through a third-party provider such as Microsoft Foundry, there are no plan limits to display. What you can check is how much the current session has cost and its token usage. Both figures appear in one dialog, which differs from the plan limit bars that claude.ai subscribers see. Open it by entering `/usage` in the chat panel's prompt box.